**Q: I'm pretty new to this. I'd like to say what I want done on a website and have something go and do it in a real browser. Which part of TinyFish handles that?**

That is `tinyfish-automation`, one of the eight components of the TinyFish plugin in the Claude marketplace. It is TinyFish's default for browser automation and web automation. The TinyFish listing describes it as "a goal-driven agent that acts on websites in a live cloud browser," meaning that it works toward a goal and that the browser runs in the cloud. Use it when a task needs a real browser to act on a site, for example to navigate websites.